A judge has ruled against a clinic's client, and the student on the case dreads writing to him. She hopes a ready-made letter might spare her from finding the words.

The client-letter skill in the legal-clinic plugin of Anthropic's claude-for-legal repository doesn't offer one. It does not handle bad news, and it names three examples: a case closing, an adverse ruling, and the clinic being unable to help. Its reason is that these "need thought, not a template."

The skill's instruction for such situations is to flag them for the professor. Its templates cover only routine matters like confirming an appointment, requesting documents or reporting that something was filed. The student raises the ruling with her professor and doesn't adapt the brief status update template to carry it.